**Decision guide: when to give up on `--web` and use `--transport http`**

Claude Code offers two homes for a remote MCP (Model Context Protocol) server. `claude mcp add --web` puts it on your claude.ai account as a connector, and `claude mcp add --transport http` puts it in your Claude Code configuration. The `--web` form requires a claude.ai login and v2.1.330 or later on Pro, Max, or Ultra, or v2.1.332 or later on Team or Enterprise.

**Switch right away** in these cases:

* The server's address starts with `http://`. Connectors added with `--web` need `https://`, and the command says `--web needs an https:// address`.
* You see `claude.ai connectors connect from Anthropic's servers`.
* You see `works without a sign-in, but claude.ai hasn't marked it as connected`. Claude Code won't load that connector's tools.

**Check one setting first** for `--web isn't available with` or `--web is off here`. The flag depends on feature-flag fetching. If you disabled fetching yourself, enable it again. If you didn't, for example because you use a third-party provider or a Claude apps gateway, switch.

**Retry first** for `--web isn't available yet`. Confirm your version and plan, then run the command again, since the plan check may still have been in progress. Switch if the message persists. Team and Enterprise users have another route: connect the connector at claude.ai/customize/connectors if it's there, or ask an Owner to add it in **Organization settings > Connectors**.

**Stay with `--web`** when only the input is wrong. A name must be 1 to 128 characters, and `--web needs the host name in ASCII` shows the host name to put in the address.